**Q: Can an on-call engineer look at an environment's work items and stats on Claude Platform on AWS without being able to poll for work?**

Yes. Give them the `aws-external-anthropic:GetEnvironment` IAM action and leave out `ProcessEnvironmentWork`. For a Claude Managed Agents environment, `GetEnvironment` authorizes three read routes under `/work`:

- `GET /v1/environments/{id}/work`
- `GET /v1/environments/{id}/work/{work_id}`
- `GET /v1/environments/{id}/work/stats`

The polling route, `GET /v1/environments/{id}/work/poll`, is the exception among these GET requests. It is mapped to `ProcessEnvironmentWork`, so an engineer holding only `GetEnvironment` can inspect work and its statistics but cannot poll. The same action also lets them read the environment through `GET /v1/environments/{id}`.